Three pieces of information make up the simplest Claude API request from Go: which model answers, a maximum token count, and the conversation to send. The Go SDK gathers them as `Model`, `MaxTokens` and `Messages` in a struct of type `anthropic.MessageNewParams`. That struct goes, after a context value, into `client.Messages.New`, which hands back a response together with an error.

```go
client := anthropic.NewClient()
params := anthropic.MessageNewParams{
    Model:     "claude-opus-5-6",
    MaxTokens: 16000,
    Messages: []anthropic.MessageParam{
        anthropic.NewUserMessage(anthropic.NewTextBlock("What is a goroutine?")),
    },
}
response, err := client.Messages.New(context.Background(), params)
```